On a single host in the back office of a climbing gym chain, containers link Claude to a class-booking MCP server through an MCP tunnel in Claude Enterprise. The developer edited the proxy address yesterday and now wants the software itself to report which way it goes out.

The tunnel client, the container that connects the stack to Anthropic, includes a `doctor` command for this. With Docker Compose, change to the deployment directory and run:

```bash
docker compose exec tunnel-client /tunnel-client doctor --config /etc/tunnel-client/config.yaml
```

The output shows how the client connects to Anthropic. To confirm that it uses the HTTP forward proxy, look at the two `relay.anthropic.com` hostnames. Each needs a `path` line that names the proxy and an `auth` line that starts with `OK`. The config path differs on Helm, where it's `/etc/tunnel-client/config/tunnel-client-config.yaml`.